**Where Claude Desktop conversations go when Google Cloud bills but Anthropic operates**

Billing through Google Cloud does not always mean that Google runs the service. In one Claude Desktop on 3P (third-party inference) configuration, Anthropic receives the users' conversations, and the terms that apply to them are Anthropic's Commercial Terms of Service. That configuration is the provider called Claude Models on Google Cloud (Anthropic managed), in which Anthropic operates the Claude API and Google Cloud bills for it.